The Open Targets connector for Claude lets academic researchers at all levels contrast their own data against existing data in the Open Targets Platform, a resource that scores target-disease associations. As an example, a researcher who has generated a list of targets can view the association evidence and the prioritization analyses for the targets on that list.